Web search on the Claude API is a server tool, run by Anthropic, that is charged per search performed. The charge comes in addition to token costs. This Python request enables it:

```python
client = anthropic.Anthropic()
response = client.messages.create(
    model="claude-opus-5-6",
    max_tokens=4096,
    tools=[{"type": "web_search_20260209", "name": "web_search"}],
    messages=[{"role": "user", "content": "What is the latest on the Mars rover?"}],
)
```

The searches that Claude performs here are billed beyond the input and output tokens. The code execution tool, also a server tool, has usage-based rates of its own on top of tokens.